An operator who runs self-hosted Claude Managed Agents on Docker Compose and wants file contents kept in a bucket has to decide how the server authenticates to that storage. Relying on the host's cloud role is the wrong choice in this setup. The bucket behind the Files API (in preview when self-hosted) needs its own credential, which the operator passes to the server.